A prototype agent built on Claude Managed Agents has served its purpose, and the developer wants it archived with a timestamp in the console. A single request covers both needs, because the response is the archived agent and its `archivedAt` value can be formatted with `DateTimeInterface::ATOM`. In the Anthropic PHP SDK (1.0.0 or later) that request is `$client->beta->agents->archive()`, given the agent's ID.

```php
$archived = $client->beta->agents->archive($agent->id);
$when = $archived->archivedAt->format(DateTimeInterface::ATOM);
echo "Archived at: {$when}\n";
```